Amara develops a research tool on Amazon Bedrock. Her users upload charts and PDF reports and ask where each answer came from, and she resends the same long instructions with every request. She wants to learn what Claude offers for these needs.

In Claude Academy's "Claude with Amazon Bedrock" course, the "Features of Claude" module gathers these topics. It has six lessons: "Extended thinking", "Image support", "PDF support", "Citations", "Prompt caching" and "Rules of prompt caching". The image and PDF lessons relate to her uploads, the citations lesson to her users' question, and the two caching lessons to her repeated instructions. Afterwards she can take "Quiz on features of Claude", which is quiz 6 of 8 and is listed at 3 minutes. The next lesson is "Introducing MCP".